Grant applications at a small nonprofit begin with a packet: background on the funder, notes from staff, and a statement of what a finished draft must achieve. The developer automating the drafts wants to hand the agent that packet, in sequence, at the moment the job is created.

The `initial_events` field in Claude Managed Agents (beta) carries it. This optional array is passed when creating a session, an agent instance within an environment, and its events are processed in order. Java and PHP call it `initialEvents`, while C# and Go call it `InitialEvents`.

Only two event types are accepted. The background and staff notes go in as `user.message` events. The success criteria go in as a `user.define_outcome` event, which needs a `rubric`, and only one such event is allowed. The array holds a maximum of 50 events, so an unusually long packet must be combined into fewer messages.